A robotics lab on Claude Platform on AWS has its agents execute inside the lab's own machines, using a Claude Managed Agents self-hosted sandbox. A graduate student wants a wall display that shows jobs still queued for those machines, and the lab's AWS administrator asks which permission the display's role needs.

The endpoint for it lists pending work for a self-hosted sandbox:

```
GET /v1/environments/{id}/work
```

It became available on Claude Platform on AWS on June 10, 2026. The IAM action that authorized it was `GetEnvironment`. The action's name mentions the environment and not the work, so someone scanning for a work-listing permission can miss it. The administrator grants `GetEnvironment` to the display's role, and the student's script calls the endpoint with the environment's ID in place of `{id}`.